Before a team turns on single sign-on (SSO) or starts provisioning with JIT or SCIM, there are points to review first. The Claude Help Center gives those points their own article within its identity management collection, apart from the setup instructions. Someone planning an SSO or provisioning rollout should look for the title "Important considerations before enabling single sign-on (SSO) and JIT/SCIM provisioning".